**List Tunnels (Claude API, Tunnels API)**

List Tunnels is the endpoint of the Claude API's Tunnels API that returns a list of tunnels. It is called with the HTTP method GET on the path `/v1/tunnels`:

```
GET /v1/tunnels
```

Like the rest of the Tunnels API, List Tunnels is in research preview, so it may change without a deprecation period. Requests need the header `anthropic-beta: mcp-tunnels-2026-06-22`.